**Q: If the feeds come back nearly empty for one of my regulators, I'd expect claude-for-legal's `reg-feed-watcher` to just search the web and fill in the rest. Doesn't it?**

It is told not to. Under the skill's "No silent supplement" rule, when a pull returns few or no results for a watchlist regulator, Claude should report what was found and stop. Filling the gap from web search or model knowledge without asking is forbidden. Claude instead offers four options: broaden the date window, try a different feed or MCP, search the web, or stop there. Web results are tagged `[web search — verify]` and should be checked against the issuing authority's website before relying on them. The skill gives its reason: "A lawyer decides whether to accept lower-confidence sources; Claude does not decide for them."